**Scenario: a second MCP server joins an Agent Skill's workflow**

Imagine a data team whose Agent Skill, a set of instructions Claude loads from `SKILL.md`, has so far used one MCP (Model Context Protocol) server named `BigQuery`. The team now wants the Skill to open issues through a second server named `GitHub`. The current draft reads:

```markdown
Look at the table layout with bigquery_schema, and if a column
seems off, log a ticket with create_issue. Put the field name in the issue.
```

The bare tool names are the first thing to change. A Skill should always write MCP tools in the fully qualified form `ServerName:tool_name`, because without the prefix Claude might fail to locate the tool and hit a "tool not found" error. The prefix was already expected with a single server, and the risk is highest now that several are available.

The wording needs work too. The draft drifts between "column" and "field" and between "ticket" and "issue", whereas a Skill should keep its terminology consistent. It also packs a workflow into loose prose when clear steps are called for, and "seems off" is abstract where a concrete example would serve. The revision:

```markdown
1. Use the BigQuery:bigquery_schema tool to retrieve table schemas.
2. Check each column's type. Example: an order_total column stored as text.
3. Use the GitHub:create_issue tool to create an issue naming the column.
```

In step 1, `BigQuery` is the server and `bigquery_schema` is the tool inside it. Step 3 follows the same pattern with `GitHub` and `create_issue`.

Before the team shares the revised Skill, it runs at least three evaluations, tries the Skill with Haiku, Sonnet and Opus, exercises it in real usage scenarios, and incorporates any applicable feedback from teammates.